Usage credits on a paid Claude plan (Pro, Max, or Ultra) can be disabled at any time after being enabled. The place to do it is Settings > Usage. While enabled, the feature lets requests continue at pay-as-you-go pricing once an included limit is fully used. After it is disabled, the subscriber has access only to the usage included in the plan.